**Decision guide: when alts-brief tries again and when it stops**

The alts-brief skill in Anthropic's Claude for Financial Advisors plugin pulls platform data through dispatched `source-extract` subagent reads. It sets narrow limits on repeating a read or a question.

**A read has failed or is late. Is the same dispatch repeated?** No. The skill says no failure is fixed that way. Claude must still finish every read in the turn, accepting a slower brief over a half-built one. An `IDENTITY MISMATCH`, or a liquid-book read held for the advisor's book-of-record answer, is not counted as outstanding.

**A read returned `PARTIAL`. Is it re-read to fill the gaps?** No. That status arises only where going on would require a write, which these reads never make, or where every call errored and a second read would meet the same errors. Filled fields are used as returned. The others read "— pending [source]", naming the platform and the reason. Mixed answers and errors come back as `OK`.

**A prose-answering platform, read inline, skipped some fields. Is it asked again?** Once, and only if its answer to the first all-fields question returned a session or conversation id. The follow-up uses that id and names just the missing fields. A new conversation, two simultaneous questions in one conversation and a second follow-up are barred, and anything still unstated is not available.

**The advisor mentions another system mid-gathering. Is the advisor asked again?** Yes. The book-of-record check is not one-time, so Claude asks before merging the new data in.

**Two systems show the same household orders of magnitude apart. Is the outlier quoted?** No. Under the Magnitude-Conflict Convention, Claude names the conflict and leaves the outlier's figures out of every table and total.